# Code review: a `./` source that exposes a hidden plugin

**Context.** A repository syncs as a plugin marketplace to a Claude Team organization. It holds a finance plugin that members can see in claude.ai and Cowork, and a draft legal plugin whose availability in **Organization settings** is **Not available**. The entries in `marketplace.json` have these `source` values:

```
finance plugin:  "source": "./"
legal plugin:    "source": "./plugins/legal"
```

**Blocking comment.** A `source` of `./` makes the repository root the finance plugin's folder, which places every other plugin in the repository inside it. The legal draft is therefore nested in the finance plugin. Any member who can see the outer plugin can read the inner plugin's files, and marking the inner one **Not available** doesn't prevent that. Claude can also load the legal plugin's skills together with the finance plugin, for example when a `skills` path in the finance plugin's `plugin.json` covers them.

**Requested change.** Move the finance plugin into its own folder so that neither plugin contains the other:

```diff
- "source": "./"
+ "source": "./plugins/finance"
```

**Follow-up 1.** The move doesn't clean up history. Earlier versions of the finance plugin keep the legal files after they are moved out. Taking them out of every version means deleting the plugin and adding it again.

**Follow-up 2.** Review the legal plugin's history before releasing it. Availability covers a whole plugin and can't be limited to one version. Once the plugin changes from **Not available** to another value, or more groups get access on Enterprise, the newly admitted members can open its earlier versions, including drafts added while it was hidden.